When Access Transparency applies to a Claude Messages API request, Anthropic's approval is needed for the request's user profile, or for the organization if there is no profile. A caller lacking that approval can switch to a profile that is approved, send the request through a workspace without Access Transparency where the organization has such a workspace, or reach out to Anthropic support. The rejection has HTTP status 400, and its `error.details.error_code` is `access_transparency_not_approved`.